**Q: So if something barely sells, the Small Business plugin's boutique example just tells the owner to stop promoting it, correct?**

Pausing is only one of the choices. The retail boutique example for the content-strategy skill in Anthropic's Small Business plugin lists three options under "Reposition / pause" for vintage hats, a low-revenue category at 3% of the sample shop's revenue. The owner can bundle hats with the bestselling leather jackets ("Complete the look"), offer 20% off to test demand, or pause them until the holiday season, when Christmas styling posts could feature them. For vintage accessories, a category declining 8% month-over-month, the example suggests similar options: bundle them or pause them until Q4.